**`CredentialCreateParams` and its place in the create call (Java SDK, beta)**

`CredentialCreateParams` describes a credential being added to a Claude Managed Agents vault, which holds MCP server credentials. Its builder has `displayName` for a label and `auth` for the authentication details. The object is the second argument of `client.beta().vaults().credentials().create`, and the first argument is the ID of the vault that receives the credential. In the code, `oauth` is a built `BetaManagedAgentsMcpOAuthCreateParams`.

```java
var credential = client.beta().vaults().credentials().create(vault.id(),
    CredentialCreateParams.builder()
        .displayName("Alice's Slack")
        .auth(oauth)
        .build());
```